**How to check an MCP resource with the MCP Inspector**

The MCP Inspector lets you test the resources of a Model Context Protocol (MCP) server from a browser. A resource exposes data at a URI: a client sends a `ReadResourceRequest` carrying that URI, and the server answers with the data stored at that address. These steps check what a client will get back from a server written with the MCP Python SDK.

**1. Define the resource.** In `mcp_server.py`, this direct resource (one with a static URI) returns the keys of `docs`, the server's collection of documents:

```python
@mcp.resource(
    "docs://documents",
    mime_type="application/json"
)
def list_docs() -> list[str]:
    return list(docs.keys())
```

The function returns an ordinary Python list. No manual conversion to a JSON string is needed, because the Python SDK serializes return values automatically.

**2. Run the server.**

```bash
uv run mcp dev mcp_server.py
```

**3. Connect.** Open the inspector in your browser and connect to it.

**4. Find the resource.** The inspector shows two lists. "Resources" contains direct, static resources, so `docs://documents` appears there. "Resource Templates" contains templated resources, which accept parameters in their URIs.

**5. Click it.** Clicking a resource tests it and displays the exact response structure that your client will receive. For `docs://documents`, expect a JSON list of file names, such as `deposition.md` and `plan.md`, matching the keys of `docs`.